The `ask` variable in a Java stream loop for Claude Managed Agents holds `Optional.of(BetaManagedAgentsAgentEvaluatedPermission.ASK)` and gates every tool confirmation. A tool-use event gets a confirmation only when its evaluated permission equals that value. In this Anthropic Java SDK (beta) fragment, `confirm` is a `BiConsumer<String, Boolean>` that sends the confirmation event, and `approve` is the developer's own function, which should deny when the run is unattended.

```java
var ask = Optional.of(BetaManagedAgentsAgentEvaluatedPermission.ASK);
// inside the event loop
var call = event.asAgentToolUse();
if (call.evaluatedPermission().equals(ask)) confirm.accept(call.id(), approve(event));
```